Claude Science animations and interactive visualizations (charts, networks, 3D views, and maps) in Claude offer two ways to look closer. The user can zoom in, or point to the data to read its values. Both are done in the interactive viewer that opens beside the chat on a computer after Claude Science has been added; a phone or tablet shows only a picture of the result or its text.